**I work in regulatory affairs, and a colleague told me Anthropic's life sciences guide imagines submissions coming together in weeks. Did she get that right, and is there anything for the clinical side?**

She did. Anthropic's Enterprise AI Transformation Guide for Life Sciences envisions regulatory teams preparing submissions in weeks instead of quarters. They would work with AI assistants that understand CFR, ICH guidelines and global requirements. The clinical side appears in the same vision: clinical operations teams resolve protocol questions and safety signals in near real time. Both points belong to Anthropic's picture of how an organization could look six months from now, so they describe an envisioned future state and are not reported outcomes.